**Q: The sales report doc from Claude.ai is great, but our ops lead likes to tinker with charts herself. Is there a way to get something she can edit?**

Yes, ask Claude for a companion spreadsheet. Alongside the report document, Claude.ai users can request a spreadsheet whose charts and visualizations are editable and refer to the data in the document. A request could be as short as this:

> Also create a companion spreadsheet with editable charts for the data in this report.

That leaves you with two deliverables: the formatted report for the meeting, and a spreadsheet in which your ops lead can work with charts that draw on the report's data.